**Catching issues early in a Claude plugin submission**

To help developers find problems early, every plugin sent to the Claude directory gets a check and a safety scan at the moment of submission. This holds whether the developer submits a single MCP connector or a plugin bundle. Anthropic calls the step auto-validation, and it is part of the directory submission portal announced on September 25, 2026.